# Timeline: a session goes quiet on a self-hosted worker

The sequence below follows one Claude Managed Agents session (beta, header `managed-agents-2026-04-01`) served by `EnvironmentWorker`, the Python, TypeScript and Go SDK helper for `self_hosted` environments. A memory store is attached, and all options keep their defaults.

**Tools are running.** After each call to a tool that runs in the sandbox, the worker checks `memory_sync_interval` (TypeScript `memorySyncIntervalMs`, Go `MemorySyncInterval`). This is the shortest gap allowed between two syncs of the attached stores, 15 seconds by default. No timer drives the check.

**The agent deletes a local memory file.** Whether the deletion also reaches the store depends on `memory_sync_deletions` (TypeScript `memorySyncDeletions`, Go `MemorySyncDeletions`).

**The session idles with a `requires_action` stop reason.** This time is not counted toward the idle limit.

**The session idles otherwise for 60 seconds.** The default limit is reached and the worker finishes with the session, which remains open. Only two other events make a worker finish: the session ends, or you stop its work item.

**A user message arrives later.** The same worker or a different one claims the session and downloads the memory stores again.

The 60 seconds can be changed:

| Worker | Setting | Five minutes | No limit |
| --- | --- | --- | --- |
| Python | `max_idle` | `300` | `None` |
| TypeScript | `maxIdleMs` | `300_000` | `0` |
| Go | `MaxIdle` | `anthropic.Ptr(5 * time.Minute)` | `new(time.Duration)` |

The `ant` CLI worker takes the flag `--max-idle`. Workers started by the `cma-sandboxes` Helm chart follow a different clock: their limit is 30 minutes, controlled by the chart's `sandbox.idleTimeout` setting.